One worker in a news-clipping service keeps a client's Claude credential in memory from startup. Shortly after the back end renews credentials, that worker's calls begin to fail while the others carry on.

This is normal for Linked billing under the Claude Platform OAuth beta. A refresh returns a new access token and a new refresh token, and the earlier access token stops working within a few minutes. From then on, a request that carries it gets `401 authentication_error`. The worker needs the new access token after every refresh. In an agent sandbox, that means rewriting `credentials/customer.json`, which the Anthropic SDK picks up without a restart.

The behavior doubles as a test: refresh a customer's tokens, wait a few minutes, send a request with the previous access token, and expect the `401`.